A session's permission mode stays the same after a TypeScript Agent SDK application sends `permissions.defaultMode` through `applyFlagSettings()`, the method that changes settings mid-session. That key doesn't alter the mode of a session that is already running, even though `permissions` rules sent the same way do apply on the next turn. Switching modes partway through a session takes the dedicated setter, `setPermissionMode()`, which like `applyFlagSettings()` requires streaming input mode.